How you set up a Jira Cloud webhook depends on how you authenticate. Someone working with an email and API token over Basic auth has to use the site admin UI, since the REST route is closed to those tokens. An OAuth2 or Connect app, by contrast, can register dynamic webhooks through the API. According to the jira-api skill in the jira plugin of `anthropics/claude-tag-plugins`, the path those apps call with `GET`, `POST` or `DELETE` is:

```
/rest/api/3/webhook
```